Route drivers for a vending machine company snap each machine so that Claude can report which rows are empty. After a move from Claude Haiku 4.5 to Claude Opus 5.6, input tokens per photo jumped although the photos were unchanged.

Claude 4.7 and later models use the high-resolution tier automatically, and the same image can take up to roughly three times more visual tokens (28×28-pixel patches) there than on a standard-tier model. A 3840x2160 px photo uses 1,560 tokens on Claude Haiku 4.5 and 4,784 on Claude Opus 5.6.

The extra fidelity serves computer use, screenshot understanding and dense documents. If spotting empty rows doesn't need it, the app should downsample before sending: a 1000x1000 px image costs 1,296 tokens on either tier. Resizing before upload also minimizes latency and simplifies workflows that rely on pixel coordinates.